Amazon Bedrock, Microsoft Foundry, Claude Models on Google Cloud (Google managed), or a model gateway that you operate: when an agent's model calls must land at one of these, the hosting choice for Claude Managed Agents is settled. With cloud sandboxes and self-hosted sandboxes, the model runs at Anthropic. You need the option where your own server directs every model call to the inference provider you configure, with the Claude API as the default. That option is self-hosted Claude Managed Agents.